Engineers at a drone-mapping company paste the same paragraph about summarizing pull requests into their review agent's prompt, then forget which copy is current. They manage the agent with the `ant apply` CLI command (version 1.30.0 or later), so the instructions can become a skill: a directory with `SKILL.md` at its root, uploaded as one bundle.

`skills/pr-summary/SKILL.md` starts with frontmatter giving a `name` and a `description`, and the instructions follow in Markdown:

```markdown
---
name: pr-summary
description: Summarize a pull request's changes and risks in the team's review format.
---

# PR summary

List what changed, why, and anything a reviewer should look at closely, in three short sections.
```

The agent file in `agents/` attaches the skill by listing the relative path to its directory, not to the `SKILL.md` file:

```markdown
---
name: Code reviewer
model: claude-opus-5-6
skills:
  - ../skills/pr-summary
---

You review pull requests for correctness, security, and readability.
```